Several clerks share one back-office assistant at a bookshop chain, and the developer wants each proposed change to record which clerk's conversation produced it. He also has his own folder of workflow instructions to use.

Both needs are arguments to `make_options` in `merchant_agent_sdk`, the Claude Agent SDK package for the merchant agent in Anthropic's anthropics/commerce-agents repository. Besides `backend`, the function accepts `config`, `session_id`, `merchant_id`, `operator`, `max_turns` and `skills_dir`. The `operator` value is what the backend stamps on the changes that the conversation stages, so passing the clerk there labels each change. The `skills_dir` value points to a project's own skills directory, which is used in place of the default `../skills`.